A user with no written invention disclosure can still start a screen in Anthropic's IP Counsel plugin. Seven questions then come back in a single batch: what the invention is, what problem it solves, how it differs, who the inventors are, whether it was publicly disclosed, its status, and its technology area. The skill waits for the answers. This is how `invention-intake`, in the ip-legal plugin of anthropics/claude-for-legal, handles the bare command below, though it also takes a title alone or a pasted or described disclosure.

```
/ip-legal:invention-intake
```